A freelance developer named Lucía keeps a `.env` file in her project folder. When she hears about a command that stages changes automatically, her first worry is whether that file could end up in a commit by mistake.

The marketplace listing for the Commit Commands plugin on claude.com addresses this directly. Among the plugin's key features, it names protection against accidentally committing sensitive files, and it gives `.env` as the example. This matters because the plugin's `/commit` command stages changes on its own and then creates a commit with an AI-generated message, so Lucía is not choosing each file by hand. The listing states the protection as a feature of the plugin; it names `.env` as one instance of the sensitive files it has in mind.